A pharmacologist at a small biotech company wants to know how two animal studies were dosed. Her usual method is to open record after record in the company's research software and jot the numbers on a notepad. She would rather just ask, the way she asks the scientist at the next bench.

Claude fits this need because it connects directly to research platforms such as Benchling, where her team keeps its experimental data. Once connected, she can query complex data in ordinary language. She sets this up by adding the Benchling connector from Customize → Connectors in Claude and signing in with her Benchling account. Then she types a plain request, such as "Summarize the study designs for ST042 and ST043 and how they're different," and Claude answers from the study data in Benchling.